One of a translation agency's linguists has approved access to the document tool again, and the agency's Python backend now holds a new pair of OAuth tokens. Until now the code threw away the stored login and built another from scratch each time.

Claude Managed Agents (beta) lets the existing vault credential be updated instead. A vault holds one user's credentials, and the update call can change secret values, `display_name` and, on environment variable credentials, `injection_location`. To rotate an `mcp_oauth` credential with the Python SDK:

```python
client.beta.vaults.credentials.update(
    credential.id,
    vault_id=vault.id,
    auth={
        "type": "mcp_oauth",
        "access_token": "xoxp-new-...",
        "expires_at": "2099-12-31T23:59:59Z",
        "refresh": {"refresh_token": "xoxe-1-new-..."},
    },
)
```

The `auth` object names the type, then supplies the new `access_token`, its `expires_at`, and the new `refresh_token` nested under `refresh`. Structural fields (`mcp_server_url`, `secret_name`, `token_endpoint`, `client_id`) cannot be changed this way.